On Google Cloud (Anthropic managed), the Claude API's beta Retrieve a Telemetry Destination endpoint is reached through `claude.googleapis.com`. The URL includes the project from `$ANTHROPIC_GOOGLE_CLOUD_PROJECT`, the location `global` and the segments `claudeOrganization/invoke` ahead of the usual path. The bearer token is a gcloud access token. The call reads one OpenTelemetry destination by ID.

```bash
curl https://claude.googleapis.com/v1/projects/$ANTHROPIC_GOOGLE_CLOUD_PROJECT/locations/global/claudeOrganization/invoke/v1/organizations/telemetry_destinations/$DESTINATION_ID \
    -H 'anthropic-version: 2026-10-21' \
    -H "Authorization: Bearer $(gcloud auth application-default print-access-token)"
```